The plan snapshot in Anthropic's Claude for Financial Advisors pre-meeting template, which normally reports net worth, probability of success and goals from the planning platform, has a rule for households with no plan on file. In that case only net worth is shown as a figure. Probability of success and goals read "not applicable — no plan on file". The template forbids writing 0% for them and also forbids leaving them out.